**Default preservation of thinking blocks and its effect on caching**

Default preservation means that earlier thinking blocks stay in context, and in the cached prefix, after user content other than a tool result is added to a Claude API conversation. It applies to every Claude Fable and Claude Mythos model, Claude Haiku 5.5, Opus models from Claude Opus 4.5 onward, and Sonnet models from Claude Sonnet 4.6 onward, so the prompt cache stays valid on them. Any model outside that list invalidates the cache on such a turn and strips all previous thinking blocks from context.